A pitch deck that writes 1,000 in one place and 1K in another shows number formatting drift. Dates can drift in format too, charts can lack axis labels or source citations, typography can be inconsistent, and footnotes or disclaimers can have gaps. Finding these defects slide by slide is the job of the visual and formatting QC step in ib-check-deck, a skill that Anthropic publishes for Claude in the Pitch Agent plugin of anthropics/financial-services.